**The `Run directory:` line in the fraud-detection skill**

`Run directory:` is the closing line that the fraud-detection skill in Anthropic's anthropics/healthcare repository tells Claude to put at the end of its response, on a line of its own. It is followed by the absolute path held in `$FRAUD_OUT_DIR`, the directory where that run's files were written. Its purpose is to let downstream graders and tools locate the artifacts.

```
Run directory: <absolute $FRAUD_OUT_DIR>
```